Effort levels on Claude Opus 5.5 produce a steep accuracy climb up to `high` on Anthropic's SWE-bench Pro coding subset. It solved 87.4% of tasks at `low` for $0.11 USD per task, 92.8% at `medium` for $0.21 USD, and 95.3% at `high` for $0.29 USD. A single run at `xhigh` reached 96.7% for $0.74 USD. Claude Sonnet 5.5 also shows that effort is a real tradeoff on long-horizon coding: `medium` scored about 7 points below its default, `high`, for about 59% of the cost per task.